**Lab exercise: try a new Compliance Access Key against two endpoints**

This exercise uses cURL to confirm a key's scopes in the Compliance API and to practice paging. Set `ORG_UUID` to an organization's `uuid`.

**Part 1: roles.** This call depends on `read:compliance_org_data`, the scope that also covers getting one role and listing or getting groups.

```bash
curl --fail-with-body -sS \
  "https://api.anthropic.com/v1/compliance/organizations/$ORG_UUID/roles" \
  -H "x-api-key: $ANTHROPIC_COMPLIANCE_ACCESS_KEY" \
  -H "anthropic-version: 2026-10-21"
```

Expect a paginated `data` array of the roles defined on that organization, each with an `rbac_role_...` `id`, `name`, `description`, `created_at` and `updated_at`. Note one ID; Get Compliance Role returns that role alone.

**Part 2: user preferences.** This beta endpoint, open only to Claude Enterprise organizations, lists the instructions current members saved for Claude.

```bash
curl --fail-with-body -sS -G \
  "https://api.anthropic.com/v1/compliance/organizations/$ORG_UUID/user_preferences" \
  -H "x-api-key: $ANTHROPIC_COMPLIANCE_ACCESS_KEY" \
  -H "anthropic-version: 2026-10-21" \
  --data-urlencode "limit=100" \
  --data-urlencode "include_unset=true"
```

A 403 Forbidden is what a key without `read:compliance_user_data` receives. Group member lists need that scope as well, so a key meant to go from groups through to their members must be created with both.

**Part 3: paging.** The value 100 is the ceiling for `limit`, and 20 applies if you omit it. If `next_page` is not `null`, add it unchanged as `page` and keep `include_unset=true` in place. Then try the same token without `include_unset`: the result is 400 Bad Request, as it would be for a changed `user_ids[]`.

**Check yourself.** A page arrives with four results. Are you finished? Only if `next_page` is `null`, which coincides with `has_more` being `false`. Short and even empty pages can come before the last one.